**I'm new to this. When I call the Claude API to look up my current organization, where does my API key go?**

In the reference example for Get Current Organization (`GET /v1/organizations/me`, listed under beta in the Claude API reference), the key travels in the `Authorization` header as a bearer token. That means the header value is the word `Bearer`, a space, and then the key: `Authorization: Bearer $ANTHROPIC_API_KEY`.

```bash
curl https://api.anthropic.com/v1/organizations/me \
    -H 'anthropic-version: 2026-10-21' \
    -H "Authorization: Bearer $ANTHROPIC_API_KEY"
```

`$ANTHROPIC_API_KEY` is a shell variable holding your key. The header is wrapped in double quotes so that the shell substitutes the real value. The endpoint then returns information about the organization associated with that key.